An intern has been handed seven tickers and told to "pull the numbers," with no list of which ones. The Task 3 workflow of the initiating-coverage skill in Anthropic's financial-services repository supplies the list for each comparable company.

Market data comes first: current stock price, diluted shares outstanding, market capitalization, total debt and cash (needed for the enterprise value, or EV, calculation) and enterprise value itself. Next are LTM (Last Twelve Months) financials: revenue, EBITDA, EBIT and net income. The list ends with NTM (Next Twelve Months) consensus estimates, the revenue growth rate and the EBITDA margin.

These inputs feed the following step, where enterprise value is divided by LTM and NTM revenue and EBITDA, and market cap is divided by estimated NTM net income.